**Telling kinds of Claude API keys apart**

An Admin API key, with no Workspace and no principal, is labeled `"legacy_admin"`. A key that sits in a Workspace but has no principal is labeled `"legacy_workspace"`. When a key does act as someone, the label is `"user"` or `"service_account"`, and the `principal` field identifies that user or service account. These four labels are the values of `key_type` on the Claude API's `APIKey` object.